**Isn't the "customer key" in EFS just the key that encrypts their bucket? And once it's in, everything we stored for them is covered, right?**

Neither is the case. With Enterprise Frontier Safeguards (EFS) on Claude Platform, the encryption key that a customer creates and you register with Anthropic is a separate key from the bucket's key. Anthropic uses it to encrypt certain data at rest.

Its protection also isn't retroactive. It covers only data written after the key takes effect, so anything written earlier stays outside it.

The whole key step is optional: you can connect a customer-held bucket and link a workspace without registering one. If you do plan to register a key, check that your organization has access to customer-managed keys, and during the beta talk to your Anthropic account team first.